Prompts and Claude's outputs are not stored when a request uses a JSON output schema, but the schema itself is cached, with the clock of up to 24 hours running from its most recent use. A tool set to `strict: true` gets identical treatment, since strict tool use shares the grammar pipeline. On Claude Platform this arrangement goes with the qualified ZDR (zero data retention) eligibility of structured outputs, which also carries restrictions for Covered Models.